Reconstructing and evaluating a clinical trial requires the information and original records of what was found, observed or done during it. Whatever is necessary for those two purposes, including original records of clinical findings, observations and other trial activities, is what the NIH/FDA protocol template in Anthropic's anthropics/healthcare repository calls source data. When the first recording of the data was made in electronic form, the template's term for it is electronic source data.